**Picking a model for an agent**

Unless a Claude Code plugin agent needs specific model capabilities, Anthropic's agent-development skill in the plugin-dev toolkit recommends running it on the same model as its parent, which is written as `inherit`. For other needs the skill offers three named choices and characterizes each: `haiku` for Claude Haiku as the fast and cheap option, `sonnet` for Claude Sonnet as the balanced one, and `opus` for Claude Opus as the most capable and expensive. Whichever value is chosen goes in the required frontmatter field `model`:

```yaml
model: haiku
```